**I keyed my per-team connector table on the group's name, and now a few rows have a null name. What happened?**

The name was never meant to be the key. In Get Connector Usage results (`GET /v1/organizations/analytics/connectors`, Claude Enterprise plan, `read:analytics` scope), `rbac_group_name` is the resolved display name of the RBAC group. It is given alongside `rbac_group_id` when name resolution is available, and it is null in two cases: the group has been deleted, or its name could not be resolved.

Key your table on `rbac_group_id` instead. That tagged identifier (`rbac_group_...`) remains the stable key even when the name is null, and it is present when the request grouped by `rbac_group_id`. Use `rbac_group_name` as a label for display, and fall back to the id when no name comes back.